**Form Design & Copy (Automations.app)**

Form Design & Copy is a plugin from Automations.app that appears in the Claude plugin marketplace on claude.com. According to its listing, it comes with 12 skills. Those skills cover two linked jobs: designing forms for websites, and writing the text on those forms, which the listing calls "conversion-focused form copy." The marketplace shows the entry under the title "Form Design & Copy - Automations.app."